`@anthropic-ai/foundry-sdk` is the package that lets the Anthropic TypeScript SDK work with Claude on Microsoft Foundry. It is one of several platform packages published separately from `@anthropic-ai/sdk`, the library for the direct Claude API, and it is installed from npm:

```bash
npm install @anthropic-ai/foundry-sdk
```

What the package provides is the `AnthropicFoundry` client, the counterpart of the clients that other packages supply for Amazon Bedrock and Google Cloud.